"Post this, edit it, or skip it?" is the question that follows every drafted review reply, so the business owner decides on each one individually. The drafts are written in the owner's voice, and the queue of unanswered reviews starts with the oldest. Praise is included: a five-star review gets a draft just as the one-star and three-star reviews do. This approval flow is shown in the Okonkwo Mechanical example report of Anthropic's review-reputation skill, in the small-business plugin.